**My understanding is that the Zoom plugin's S2S OAuth with Redis example attaches its token middleware per router and defaults to port 8080. Have I got that right?**

Yes on both counts. In this Server-to-Server OAuth example from the Zoom plugin, a partner-built Claude plugin in Anthropic's knowledge-work-plugins repository, `index.js` mounts `tokenCheck`, the middleware that manages tokens, in front of two routers:

```javascript
app.use('/api/users', tokenCheck, require('./routes/api/users'));
app.use('/api/meetings', tokenCheck, require('./routes/api/meetings'));
```

The port is set with `const PORT = process.env.PORT || 8080;`, so 8080 applies unless `PORT` is defined. The same file loads `dotenv`, calls `redis.connect()` at startup, and adds `express.json()` as a global middleware.